A bicycle manufacturer's warranty desk follows a detailed procedure for judging frame damage claims. The developer has uploaded that procedure to Claude Platform for the organization and now needs the claims agent to actually use it.

In Claude Managed Agents, an uploaded procedure like this is a custom skill: domain expertise created through the Skills API, which is out of beta and needs no beta header. The agent's `skills` array references it with `type` set to `"custom"` and `skill_id` set to the skill ID from the Skills API, such as `"skill_abc123"`. Pre-built Anthropic skills differ, since they use `type: "anthropic"` with a name such as `"pdf"`. Creating the agent uses the `managed-agents-2026-04-01` beta. In Python:

```python
agent = client.beta.agents.create(
    name="Warranty Agent",
    model="claude-opus-5-6",
    system="You assess warranty claims.",
    skills=[{"type": "custom", "skill_id": "skill_abc123"}]
)
```

The agent draws on the procedure automatically when a task makes it relevant.